**Worked example: budgeting a year of Claude Mythos 5.1 traffic**

An organization verified through one of Anthropic's verification programs, which access to Claude Mythos 5.1 requires, expects 20 million input tokens and 4 million output tokens per month. Prices are quoted per MTok, meaning per million tokens.

*Step 1: base cost.* Claude Mythos 5.1 charges $10 / MTok for input and $50 / MTok for output, so the month costs $200 + $200 = $400. Sent through the Batch API, which takes 50% off input and output, the same volume costs $200.

*Step 2: prompt caching.* A cache read on Claude Mythos 5.1 costs $0.25 / MTok, or 2.5% of the base input price, while cache writes cost $12.50 / MTok (5-minute) or $20 / MTok (1-hour). The read percentage varies by model. Claude Opus 5.6, for example, uses 5%. To compare models, take the figures from the Claude Platform Pricing page at https://platform.claude.com/docs/en/about-claude/pricing, where Anthropic keeps the complete price list with batch discounts and caching rates.

*Step 3: the time horizon.* Claude Mythos 5.1 was released on September 1, 2026, and its retirement is set for not sooner than September 1, 2027. A budget that runs past that date should be checked against the "Model deprecations" page (https://platform.claude.com/docs/en/about-claude/model-deprecations), which gives lifecycle status and retirement commitments for each Claude model.

*Step 4: name the model precisely.* The budget should record the identifier that requests will use, `claude-mythos-5-1` on the Claude API. Claude models are named and versioned through model IDs, aliases and pinned snapshots, and the "Model IDs and versioning" page (https://platform.claude.com/docs/en/about-claude/models/model-ids-and-versions) describes how the three work.